# Readiness checklist before building on the Safety Cases API

Seven calendar days is the time a team has, once Anthropic sends it a Safety Case, to notice the case, investigate it, and respond. The Safety Cases API lets an organization's own tools do that work over HTTP: they discover each new Safety Case, read the messages flagged in it, and submit the team's response. Go through these items before writing the integration.

**Status and terms**

- [ ] The team knows that the API is a beta part of the Compliance API.
- [ ] The team knows that Enterprise Frontier Safeguards, which the API is documented under, is itself in beta. It is offered under the customer's agreement with Anthropic, such as the Internal use only terms, the Commercial Terms of Service, and the Service Specific Terms.

**Platform**

- [ ] The organization uses one of the three platforms that offer the beta: the Claude API, Claude Platform on AWS, or Claude Models on Google Cloud (Anthropic managed).
- [ ] The Compliance API is turned on. This step comes first on all three platforms.

**Requests**

- [ ] Each request carries the `anthropic-version` header, whichever platform receives it.
- [ ] On Claude Platform on AWS or Claude Models on Google Cloud (Anthropic managed), any sample that sends Claude API credentials to `https://api.anthropic.com` has been changed to use that platform's credentials and base URL.

**Proof of access**

- [ ] A request that lists Safety Cases has returned 200. An empty list passes this check, because the status code is what shows that the caller can list cases.